**Usage fields for prompt caching**

`cache_creation_input_tokens`, `cache_read_input_tokens` and `input_tokens` are the three Claude API response fields for monitoring prompt cache performance. They report tokens written to the cache, tokens retrieved from it, and tokens after the last cache breakpoint, respectively. All three sit within `usage` in the response; with streaming, look in the `message_start` event. This Python SDK example prints them:

```python
client = anthropic.Anthropic()

response = client.messages.create(
    model="claude-opus-5-6",
    max_tokens=1024,
    cache_control={"type": "ephemeral"},
    system="You are an AI assistant tasked with analyzing literary works.",
    messages=[
        {
            "role": "user",
            "content": "Analyze the major themes in 'Pride and Prejudice'.",
        }
    ],
)
print(response.usage.model_dump_json())
```